**Should an Inference hooks server reject block types it has never seen?**

*I like strict schema validation, so my plan is to fail any request containing a block outside `text`, `tool_use`, `tool_result`, and `attachment`.*

That plan breaks the protocol. For Inference hooks, a feature of Claude Enterprise organizations, a content block with an unfamiliar `type` is a forward-compatible addition. Your AI security server, the service that returns allow or deny verdicts, must not reject a request because the type is unrecognized.

Such a block promises one field only: `type`. Don't assume it has `text`, `content`, or anything else. Your policy is free to examine whichever other fields happen to be present, so loosen the validator to accept unknown types and read their remaining fields defensively.